For a corpus of more than a few dozen clinical notes, Anthropic's clinical-note-extract skill (in the experimental Claude for Healthcare plugin) provides a runner that takes a notes directory, a schema and an optional output file:

```
bun <skill-dir>/scripts/batch.ts <notes-dir> <schema.json> [out.jsonl]
```

Settings such as `NE_CONCURRENCY=12` and `NE_MODEL=sonnet` configure it. The runner, `batch.ts`, is needed at that size because the ordinary workflow carries note text inside its `args`, which caps each call.